**A teleported session opens with an empty conversation**

On older Claude Code versions, `claude --teleport` or `/teleport` could report success and show a cloud session with no conversation in it. One cause was a failed read of the session's history, which Claude Code made no second attempt at, and the message `Failed to fetch session from Sessions API` didn't necessarily appear to signal the failure. That behavior belongs to versions earlier than v2.1.296.